How many model calls did that answer take? A spreadsheet-cleanup assistant on Claude Managed Agents tries to show this by counting `session.status_running` events, and the counter reads 1 for every turn.

That event appears once, at the opening of a turn. The per-request markers are the span events. With `agent.message` previews enabled through event deltas (beta), each model request in a turn that completes normally produces this order:

1. `span.model_request_start`
2. `event_start`, which announces the upcoming message's `id`
3. The `event_delta` events, one for each text fragment
4. The buffered `agent.message`
5. `span.model_request_end`

The connection's other buffered events are interleaved with this sequence. The assistant can reset its counter on `session.status_running`, add one on each `span.model_request_start`, and reconcile live text within each bracket. On a turn that errors or is interrupted, step 4 might never arrive, while step 5 still does.